The plan for a podcast network's internal show-notes generator is to launch with a temporary key named "test" and detach it once the production key is ready.

That plan doesn't work for a workspace with Enterprise Frontier Safeguards (EFS), in beta on Claude Models on Google Cloud (Anthropic managed). Selecting a customer-managed key under **Encryption key** in the Claude Console and then saving or creating the workspace attaches the key permanently. A customer-managed key is one that the customer creates in Google Cloud KMS and registers with Anthropic.

The team should read the limitations of customer-managed keys before saving or creating the workspace, and select only a key that it intends to keep. The key is optional: a workspace without one uses an Anthropic-managed key.